**Iterating over a pypdfium2 `PdfDocument`**

A `PdfDocument` in pypdfium2, the Python binding for PDFium, can be looped over page by page with `for i, page in enumerate(pdf):`. "PDF Processing Advanced Reference", part of the pdf skill in the research agent of Anthropic's claude-agent-sdk-demos repository, uses this loop twice. One example renders every page at `scale=1.5` and saves it as a JPEG with `quality=90`. The other calls `page.get_text()` on each page to extract its text.

```python
import pypdfium2 as pdfium

pdf = pdfium.PdfDocument("document.pdf")
for i, page in enumerate(pdf):
    bitmap = page.render(scale=1.5)
    img = bitmap.to_pil()
    img.save(f"page_{i+1}.jpg", "JPEG", quality=90)
```